**Q: There's no MCP anything in my Claude for Desktop window. I figured the controls would be there by default so I could add my server. Is my install broken?**

A missing interface doesn't mean that the install is broken. The Model Context Protocol (MCP) UI elements show up in Claude for Desktop only if at least one server is properly configured. You add servers by editing the app's configuration file, `claude_desktop_config.json`, under the `mcpServers` key. This macOS/Linux entry adds a Ruby server named "weather":

```json
{
  "mcpServers": {
    "weather": {
      "command": "bundle",
      "args": ["exec", "ruby", "weather.rb"],
      "cwd": "/ABSOLUTE/PATH/TO/PARENT/FOLDER/weather"
    }
  }
}
```

Save the file and restart Claude for Desktop. If the elements are still absent, check that the entry is correct.